Members show up in a Claude for Government organization after signing in through the tenant's identity provider, but only if the routing rules set by the tenant administrator direct them to that organization. Single sign-on and provisioning are the tenant administrator's to configure. An organization owner therefore does not set them up in the organization setup wizard, including on its first step, **Welcome**.